An account executive's assistant asks the company's integration engineer for a morning view of upcoming sales calls. The engineer searches for a permission with "meeting" or "schedule" in its name and finds none under the Zoom Revenue Accelerator prefix she expected. The explanation is in the granular-scopes reference of the Zoom plugin, part of Anthropic's knowledge-work-plugins repository. Under its ScheduleMeetings heading, the single endpoint "List scheduled meetings" is paired with the conversation-listing OAuth scopes, `zra:read:list_conversations` or `zra:read:list_conversations:admin`. These are the same permission strings that the reference gives for List conversations. An app that already uses them to list Zoom Revenue Accelerator conversations therefore has the scope listed for scheduled meetings too.